Finding out what role a given user has in a Workspace takes one Claude API request. Put the Workspace ID and the User ID into `/v1/organizations/workspaces/{workspace_id}/members/{user_id}` and send it with GET, which calls the beta Get Workspace Member endpoint. In the sample reply the role is `"workspace_admin"`, and the field to read for it is `workspace_role`.